Cloudflare's MCP server is Anthropic's reference example of designing a Model Context Protocol (MCP) server for code orchestration. It has two tools, `search` and `execute`, that cover about 2,500 endpoints in roughly 1K tokens. In this pattern the server exposes a thin tool surface that accepts code: the agent writes a short script, the server runs it in a sandbox against the API, and only the result comes back. Anthropic recommends it for services with hundreds of distinct operations, such as Cloudflare, AWS or Kubernetes.